**Max effort on one hard question, default elsewhere**

*Most prompts in my Swift app are routine, but one analysis call should run at Claude's `max` effort. Do I have to pin the whole model to `max`? And what happens on the other calls?*

Pinning isn't needed. Apple's Foundation Models framework names reasoning levels only up to high, but Claude for Foundation Models (beta, for the OS 27 releases) lets a single request go further: give it a custom reasoning level that names the Claude effort, `.custom("max")` or `.custom("xhigh")`, and it maps directly. The model must accept that level, and leave `fixedEffort:` unset, since it overrides per-request hints.

Any call that sends no effort gets the model's default level from the Claude API. That default isn't universal; it differs from model to model.